**Q: I'm new to this kind of spec. What sorts of users does Canopy have, and can a project add its own fields?**

Canopy, the project management app described in `prompts/canopy/BUILD_PLAN.md` in Anthropic's archived `riv2025-long-horizon-coding-agent-demo` repository, gives each user a `role` of `admin`, `member` or `viewer`. A user's display name and email are required.

Projects can define custom fields. Each custom field belongs to one project through a required `projectId`, has a required `name`, and takes one of six types: `text`, `number`, `date`, `select`, `multiselect` or `user`. For the `select` and `multiselect` types, an `options` array of strings holds the choices. Custom fields also have an `isRequired` boolean and a `sortOrder` number.